"We don't want our users to have the cognitive load of putting more and more prompts to get the result," said Vishal Virani, stating the goal behind his website-generation platform. He told Anthropic that the company was using "almost everything in the Anthropic system." At that time this extended to early-stage experiments with Anthropic's Agent SDK for future capabilities. Virani is CEO and co-founder of Rocket, the subject of the case study.